**Q: My team's brand docs range from "be authentic" to detailed word-choice rules. Does Tribe AI's Brand Voice plugin for Claude Cowork treat those the same when it ranks what it finds?**

No. The plugin's discover-brand skill ranks discovered brand materials on five factors, and the fourth, Specificity, counts for 15% of the composite score. Its principle is that detailed, actionable guidance outranks vague principles. The scale has four levels:

- 1.0: specific rules with examples ("Use 'platform' not 'tool'")
- 0.7: detailed guidelines ("Tone should be warm but professional")
- 0.4: general principles ("Be authentic")
- 0.2: abstract values only ("We believe in innovation")

A page that only says "Be authentic" earns 0.4 on this factor, while a word-choice rule with an example earns the full 1.0.